A developer at a property-management firm has two projects. One is a tenant-facing assistant that sends questions to Claude and uploads lease files. The other is an internal dashboard that reports on the firm's Claude organization. She asks which kind of secret each project needs.

A Claude API key is a secret that you create and send with each request, and it comes in two kinds, each named for its main job.

| Key | Works with |
| --- | --- |
| Developer API key | APIs that call Claude, such as Messages, Files, and Managed Agents |
| Admin API key | APIs that manage and report on an organization, such as the Admin API and the Compliance API |

The tenant assistant uses Messages and Files, so a Developer API key suits it. The dashboard reports on the organization, so the Admin API key is the kind that matches its job.